Linking works end to end in a sheet-music cataloging service, yet its unlink feature returns `invalid_client`. The developer attached the app's signed proof of identity when starting links and exchanging codes, and skipped it for unlinking.

Claude Platform OAuth applies JWT client authentication (RFC 7523) at three endpoints, not two:

- Pushed authorization request (PAR): `https://auth.claude.com/v1/oauth/par`
- Token: `https://auth.claude.com/v1/oauth/token`
- Revocation: `https://auth.claude.com/v1/oauth/revoke`

Every `POST` to them carries `client_id`, `client_assertion_type` (`urn:ietf:params:oauth:client-assertion-type:jwt-bearer`), and `client_assertion`, a short-lived JWT signed by your identity provider. They go in the body, since credentials in a URL query string are rejected. A confidential client can substitute `client_secret` for the two assertion parameters. The app's **Client authentication history** in the Claude Console doesn't record the revocation endpoint.

Claude Platform OAuth is a Beta Service that can change and might not suit production use.